**scan-plugins pin check: detection and severity**

The pin check in the scan-plugins GitHub Action (anthropics/claude-plugins-community) looks for MCP servers launched through a package runner with a floating, unpinned spec. Detection is always on. It emits a `::warning` for each floating server, adds an `Unpinned auto-exec` column to the summary, and puts `unpinned_autoexec_runtime` and `unpinned_autoexec_specs` fields on the `scanned` and `pin-scanned` outputs. Severity is left to each consumer. The default only annotates, while this input fails the job on any non-waived floating launcher:

```yaml
fail-on-unpinned-autoexec: true
```